When a tool defined in Java should be callable from code execution on the Claude API, the tool's definition lists code execution as an allowed caller:

```java
.addAllowedCaller(Tool.AllowedCaller.CODE_EXECUTION_20260120)
```

Once a response comes back, the request after it reuses the container id:

```java
.container(response.container().get().id())
```

This pattern is programmatic tool calling. The Anthropic Java SDK runs it through `client.messages()` with no beta endpoint, using `Tool`, `ContentBlockParam` and `CodeExecutionTool20260120`.